**Does each round of tool results use up one of my `thinking_turns`? I'm unsure what counts as a turn.**

Tool results alone do not start a new turn. For the `clear_thinking_20251015` strategy in Claude API context editing (beta header `context-management-2025-06-27`), `keep: {type: "thinking_turns", value: N}` follows these rules. A user message made up only of `tool_result` blocks continues the assistant turn in progress, so six tool round trips on one task still form a single turn. Any other user message, such as a typed follow-up, opens a new turn. N includes the turn in progress, and it also includes turns that contain no thinking blocks. An assistant reply with no thinking therefore still occupies one of the N slots.